**Clear task boundaries for Claude Code cloud sessions**

Scoping a task with clear boundaries means setting its limits before it starts so that Claude doesn't need guidance mid-task. The practice applies to Claude Code cloud sessions, in which Claude works on a GitHub repository inside an isolated virtual machine and creates a pull request when finished. Examples of well-bounded work include extracting code, splitting up a large file into named parts, or updating `CHANGELOG.md` with all changes since a specific release tag such as v2.3.0.